`ListenerContext` is the TypeScript interface that the email-agent demo in anthropics/claude-agent-sdk-demos passes to each listener, a file that responds to email events. Its email operations cover archiving, starring, read state and labels. All of them take string arguments and return `Promise<void>`:

```typescript
archiveEmail(emailId: string): Promise<void>
starEmail(emailId: string): Promise<void>
unstarEmail(emailId: string): Promise<void>
markAsRead(emailId: string): Promise<void>
markAsUnread(emailId: string): Promise<void>
addLabel(emailId: string, label: string): Promise<void>
removeLabel(emailId: string, label: string): Promise<void>
```